Review of every item is the part of a Claude Managed Agents (beta) dynamic workflow run that raises quality, whereas reading in parallel and combining supplies speed and coverage. Its scope is limited to the items of a run. An agent that answers one question at a time, such as Q&A over documents or a support agent, still works out each answer itself, with no added checkers, voters or second passes, since each extra pass multiplies the cost of every answer. A checker that the user explicitly requests is the exception.